The all-elements rule, part of the US claim-charting framework, is stated in the `fto-triage` skill of Anthropic's ip-legal plugin as follows: a claim is infringed only if the accused product practices every element of at least one claim. Missing one element literally means there is no literal infringement of that claim. For this reason the freedom-to-operate skill tells Claude not to skip any element when charting a claim against a product.